**Decision guide: which RAG metric answers your question?**

The Claude Cookbook's guide to retrieval augmented generation (RAG), published July 2, 2024, tracks five metrics for a system that retrieves document chunks and has Claude answer from them. Precision, Recall, F1 Score and Mean Reciprocal Rank (MRR) describe retrieval, and End-to-End Accuracy describes the complete system. Choose by what you want to learn.

**You need one number for retrieval quality.** Use the F1 score, which balances precision (the share of retrieved chunks that are relevant) against recall (the share of relevant chunks that were retrieved). It is particularly helpful with uneven class distributions, and when false positives and false negatives both matter to you.

**You care about ordering.** Use MRR @k. It shows how well relevant information is ranked: how soon someone reading from the top of the results would reach what they were looking for. Scores fall between 0 and 1, and a score of 1 means that a correct result is in first place for every query.

**You must favor either precision or recall.** The two often pull against each other, and the right balance depends on the use case. Many RAG systems put high recall first, on the reasoning that an LLM can filter out less relevant material while it generates the answer.

**You want to know whether the final answers are right.** Use End-to-End Accuracy, the number of correct answers divided by the total number of questions. Because it spans everything from retrieval to answer generation, it reflects both stages at once.

The guide evaluates retrieval and end-to-end performance separately, so the four retrieval metrics are read alongside End-to-End Accuracy and not replaced by it.